The author of a Model Context Protocol (MCP) client library notices that a server has several ways to say "not done yet", and she wonders whether cancelling or failing will behave alike in each. The MCP roadmap updated 2026-11-16 names this exact risk. Tasks, `subscriptions/listen` and progress notifications are spread across multiple Working Groups, and they could become three answers that share no lifecycle, cancellation model or error surface.

The planned response is a composition review, carried out by the Tasks & Events and Transports Working Groups with the Agents Interest Group. Its aim is that primitives in the making, such as Tasks and Triggers, compose cleanly with each other and fit concrete use cases. Those groups are where her observations belong. The review is a roadmap plan rather than a firm commitment and may be delivered differently.